Account data for an organization's users isn't covered by customer-managed encryption keys (CMEK) on Claude Platform. It includes names, email addresses, and profile pictures, and Anthropic's key encrypts it. User profiles are treated the same way: fields such as `name` and `metadata` are under Anthropic's key and not the customer's. Sensitive personal data shouldn't be stored in profile `metadata`.